The hosting option on Microsoft Foundry determines where prompts sent to Claude Sonnet 5.6 are processed. You pick it while deploying the model (`claude-sonnet-5-6`) with **Custom settings**. The default choice, **Hosted on Azure**, comes with two limits: some features aren't supported under it, and it isn't available to every Azure subscription.